`ant beta:worker poll` is the `ant` CLI command that serves the queue of a self-hosted environment in Claude Managed Agents (beta). It claims work items from that queue and runs each item's session in process. Adding the `--on-work` flag changes the second step: the command calls your script for every work item instead of running the session itself.

```bash
# Run sessions in process
ant beta:worker poll

# Call a script for each work item
ant beta:worker poll --on-work ./handle-work.sh
```

Both commands read the environment from `ANTHROPIC_ENVIRONMENT_ID` and `ANTHROPIC_ENVIRONMENT_KEY`.